Installing the Lua language server on Linux depends on the distribution, although the package is called `lua-language-server` in each documented case. A Fedora user runs `sudo dnf install lua-language-server`. On Arch Linux the command is `sudo pacman -S lua-language-server`. For Ubuntu or Debian the route is snap, with `sudo snap install lua-language-server --classic`. All three commands come from the README of lua-lsp, the plugin in Anthropic's anthropics/claude-plugins-official repository that provides Lua code intelligence and diagnostics in Claude Code.